**Prompt injection and Claude Managed Agents: is the model's resilience enough?**

*My agent runs Claude Opus 5 and reads web pages and tickets. Claude resists hidden instructions, so can I skip locking down the deployment?*

No. The attack you describe is prompt injection: instructions hidden in content that an agent reads end up steering the agent. The Claude models supported in Claude Managed Agents (beta), including Claude Opus 5, are inherently resilient to it, but model behavior is not a security control.

Configure the Managed Agents security settings anyway, because they limit the effect when an injection attempt does succeed. Examples include giving the agent the smallest tool set, limiting networking, keeping credentials in vaults, and requiring approvals for risky actions.